**Q: Our connector's authorization URL already sets `idp_hint` for our own purposes. Claude just overwrites it with its value, right?**

It doesn't. If the authorization URL already carries an `idp_hint` value, Claude doesn't add `idp_hint=claude`. The visible effect is that both options in the connector sign-up dialog box, **Continue with Claude** and **Use a different login**, work the same way.

The fix is to tell Anthropic support that your URL has its own value. Before you write to them, log out of your product in the browser and retry, since a logged-in browser can also make the two options look identical. Signing in with Claude is a beta service, so its parameters and behavior can change.